# What Claude for Excel is and what it does

Claude for Excel is an add-in that puts Claude inside Microsoft Excel. With a workbook open, a user can question it, change assumptions while the formula relationships stay intact, debug errors, and build or populate models, all without switching to another application. The add-in is generally available, and the Pro, Max, Team, and Enterprise plans include it.

The work that Claude for Excel handles falls into a few groups.

**Explaining a model.** A user can ask Claude to trace assumptions, explain a formula, or walk through the way a number was derived. A typical request is "What assumptions drive the gross margin forecast?" The answer carries cell-level citations, which are references to specific cells. Clicking a citation navigates to the cell that it names, so the user can compare the explanation with the workbook itself.

**Fixing errors.** Claude for Excel identifies errors and their root causes, and it resolves them.

**Creating content.** The add-in can generate a new spreadsheet model, or it can populate a template that already exists.

**Changing inputs.** When a user adjusts an assumption through Claude for Excel, the formula relationships that depend on it are preserved.

These tasks are not confined to a single sheet. Claude for Excel works across multi-tab workbooks, which suits models that keep inputs, calculations, and summaries on separate tabs.